A hotel group had switched Claude off in its social chat channel. After a Terraform apply that never mentioned the on/off switch, Claude was back on.

In Claude Tag (beta API, Claude Enterprise organizations only), Claude is on when no settings level sets `enabled`. The Anthropic Terraform provider clears `enabled` when a channel or workspace resource omits it, and the inherited value takes over. A stored `false` that is cleared turns Claude on unless the inherited value is `false`. The reverse also happens: a stored `true` that is cleared turns Claude off if the inherited value is `false`.

The hotel group keeps the channel off by stating it explicitly:

```hcl
settings = {
  enabled = false
}
```

A real configuration should also declare any `instructions`, `model`, `environment_id`, or `guest_policy` it wants to keep.